Taped to a monitor at a subtitle-translation studio is a handwritten list of Claude model names and prices. Nobody remembers when it was last checked, and the team now wants to move its Python service to a newer model without surprises.

The `claude-api` skill, an open-source Agent Skill bundled with Claude Code, addresses both needs. It carries current model information, namely model IDs, context window sizes, and pricing, so the developer can ask Claude Code for those details instead of trusting the list.

For the upgrade itself there is a subcommand:

```text
/claude-api migrate
```

It gives step-by-step guidance for migrating Messages API code to a newer Claude model. The guidance includes breaking changes and also behavior shifts, both of which the studio wants to know about before it switches its translation jobs over.